A developer running Claude Managed Agents may want to review what an agent has saved, fix a memory that turned out wrong, or load content into a store outside any session. All three jobs are done host-side, by calling the API directly on the memory store, the public-beta collection of text files that outlives individual sessions. In the Python SDK the calls for this sit under `client.beta.memory_stores.memories`, which offers `list`, `retrieve`, `create` and `update`, among others.